The NIH Genomic Data Sharing Policy, as described in the template of Anthropic's clinical-trial-protocol skill, applies to all NIH-funded research that generates large-scale human or non-human genomic data, as well as to the use of these data for subsequent research. The template's example text says large-scale data include genome-wide association studies (GWAS), single nucleotide polymorphism (SNP) arrays, and genome sequence, transcriptomic, epigenomic and gene expression data.